# Review: a runbook for MCP timeouts in Claude Code

A teammate submitted this runbook entry for MCP server connections that time out while a laptop sleeps or its clock is set forward.

```text
Symptom: MCP server "<name>" connection timed out after <N>ms
Shell:   repeat `claude mcp list` until the server connects
SDK app: call reconnectMcpServer()
```

**Comment on the symptom line.** That wording is the kind of message Claude Code showed for this case before v2.1.307. Starting with that version, a timeout that coincides with a forward jump of the system clock reads `MCP server "<name>" connection timed out. Your computer went to sleep or its clock changed while connecting.` List both strings with their versions, so that readers on either side of the change find the entry.

**Comment on the shell line.** Rerunning the command is right, and it applies equally to `claude -p` and `claude mcp get`. The open-ended repetition is the problem. If the rerun fails with a message starting `Skipping connection (recent failure cached`, the correct move is a 15-minute wait before the next run.

**Comment on the SDK line.** `reconnectMcpServer()` is the name in the TypeScript Agent SDK only. A Python Agent SDK application calls `ClaudeSDKClient.reconnect_mcp_server()`. Name the language next to each.

**Missing step.** The computer has to stay awake until the new attempt finishes.

Suggested revision:

```text
Symptom (v2.1.307 and later): ...Your computer went to sleep or its clock changed while connecting.
Symptom (earlier versions):   ...connection timed out after <N>ms
Always:     keep the computer awake during the retry
Shell:      rerun the command; on "Skipping connection (recent failure cached", wait 15 minutes and rerun
TypeScript: reconnectMcpServer()
Python:     ClaudeSDKClient.reconnect_mcp_server()
```